Before version 0.5.0, bubblewrap prepares the mount point for a file bind by creating a file at the destination rather than binding over the existing entry. On a read-only mount that fails, and on a fifo it blocks. As a consequence, denying reads of, or masking credentials at, a fifo, socket or device node requires bubblewrap 0.5.0 or newer in Anthropic Sandbox Runtime (srt), although its general minimum is 0.4.0.